**Our gateway logged a `400` mentioning `cache_control` from Claude Code, yet the session carried on. What happened?**

Claude Code recovered by itself. It normally puts a `cache_control` marker, which flags content for prompt caching, on the system context block it appends mid-conversation, such as file-change notices. If a gateway rejects that marked request with a `400` error naming `cache_control`, Claude Code sends the request again with the marker relocated from the block to your last conversation message. The marker stays in that position until Claude Code exits. From then on the system context block is billed as uncached input, while your conversation remains cached.